**Q: Getting "Claude is disabled in this channel" in Slack. So someone switched it off for just this one channel?**

Maybe, but the cause can be wider. That notice means Claude Tag is turned off at one of three levels: the channel, the workspace the channel belongs to, or the whole organization. Resolving it takes your Claude admin, meaning whoever manages your organization's Claude account at claude.ai.

A related notice starts "Claude is off in channels shared across your Slack workspaces". It also goes to the Claude admin. In both cases, tell the admin which notice you saw, and ask whoever set Claude up in your workspace if you don't know who the admin is.